The tokenizer that debuted in Claude Opus 4.7 supplies the counts behind usage and billing on Claude Fable 5, 5.1 and 5.2 and Claude Mythos 5, 5.1 and 5.2. A tokenizer turns text into tokens, and this one yields roughly 30 percent more of them than the tokenizer on models before Claude Opus 4.7, with the exact increase depending on the content. Reported usage and charges on these six models are therefore based on the higher counts, even when the prompt text is the same as it was on an older model.